**Q: I'm new to this. Is resuming a saved SSH session in Claude Desktop like opening a transcript to read?**

It does more than display text. When Claude Desktop (6.28899.6 or later, on Amazon Bedrock) resumes a session saved on a Linux or macOS SSH host with `/resume`, the Claude Code engine treats the conversation as its own earlier turns. Like `claude --resume`, it acts on what the session file records without asking you. For example, it sets up the session's scheduled prompts again, so they run when they are due. Claude Desktop doesn't vouch for what a session file holds, and you can select, by its title alone, a conversation that you have never seen.